When a new rule lands, a legal team needs three answers: what changed, what applies to the company, and what has to be done by which date. A document that gives those answers is a compliance brief or applicability brief. To draft one, the regulation has to be read against the company's product descriptions and current policies, not in the abstract. Claude Cowork does this work: given the regulation and those company documents, Claude writes the brief for product and compliance leads.